`stop_reason: requires_action` takes precedence over `budget_reached` at the session level in Claude Managed Agents. This applies when one thread is waiting on a tool ask (a call that needs the client's confirmation or result) while another thread is paused at the budget cap. The client answers in the normal way, for example with `user.tool_confirmation` or `user.custom_tool_result`. Settling the ask does not trigger a model request.